**From choosing an AWS credential to attaching the right policy**

You are deploying the process that runs agent tool calls on your own infrastructure, a Claude Managed Agents (beta) self-hosted worker, and you access Claude through Claude Platform on AWS. It can authenticate with an API key created in the AWS Console or with AWS IAM using SigV4. Next, identify the IAM principal the worker runs as. Besides two STS actions that you grant separately (`sts:GetWebIdentityToken` and `sts:TagGetWebIdentityToken`), it gets a managed policy named `AnthropicSelfHostedEnvironmentAccess`.